Owen, an IT manager at a furniture maker, wrote a bot that reminds his team about every Claude security control with no sign-off on record. A teammate replies that she signed one of them last week.

The bot reads the Compliance API's security posture endpoint, `GET /v1/compliance/organizations/{organization_id}/security_posture`, and treats a null `attestation` (the saved sign-off on a control) as "nobody attested". That is only one of the reasons for null. The field is also null when attestations of that kind are not enabled for the organization, and while the control's `status` is `descriptive`, `not_applicable` or `not_evaluated`. It is null as well when the stored attestation is of a kind that this endpoint does not return.

Null therefore does not prove that nobody has attested. Owen rewords the message to "no attestation returned" and skips controls with those three statuses.